**Team memo: effort estimate for the one-value enum change in our Go services and `ant` scripts**

Our upgrade to Claude API version `2026-10-21` means Go SDK v2 and `ant` CLI 2.0.0. One item in it turns one-value enums into constants. In earlier versions, a required field with a single possible value had its own enum type with one member, and those types are now removed. The C#, Go, Java, PHP, and Ruby SDKs are affected, along with one CLI flag. The JSON that the SDK sends and reads stays the same, so this item is source edits only.

**Shell scripts: no work.** Several jobs run `ant beta:sessions:resources add` with `--type file`. In v2 the flag is optional on that command, because `file` is all it can be and the CLI supplies it. Passing it explicitly remains valid.

**Go, where to look.** Search for `Type` on structs under `client.Beta`. Nearly all affected fields sit in Agents, Deployments, Deployment Runs, Dreams, Environments, Memory Stores, Sessions, User Profiles, and Vaults. Their new types come from the `shared/constant` package, the pattern that `TextBlockParam.Type` already followed.

**Go, what to skip.** Optional fields keep their enums. Do not strip the enum from `BetaManagedAgentsBashToolConfigParams.Type`.

**Go, structs that end up empty.** When the fixed `Type` was a struct's only field, v2 adds a constructor. The always-allow policy for beta Managed Agents is an example, and it can be written two ways:

```go
policy := anthropic.NewBetaManagedAgentsAlwaysAllowPolicyParam()
```

```go
// as a union member
OfAlwaysAllow: &anthropic.BetaManagedAgentsAlwaysAllowPolicyParam{}
```